An IT manager at a logistics company has set up single sign-on (SSO) for its Claude organization, with just-in-time provisioning. A department head asks why new hires can't simply find the company's organization when they sign up with their work email, the way a friend's staff can at another firm.

What the department head describes is organization discovery, which lets people signing up for Claude with a work address find and join their company's Team or Enterprise organization. It doesn't apply to organizations that have SSO enabled. For the logistics company, the existing provisioning settings, just-in-time provisioning included, carry on unchanged.

If the manager wants organization discovery instead, the order matters: SSO has to be turned off first, and only then can discovery be enabled for the Claude organization.